**Three steps per turn for an open-ended chat**

Keeping one conversation with Claude Opus 5.6 going for a long time takes three steps per turn in the Anthropic Python SDK: record the user's message, send the history, and record everything that comes back. The middle step carries the beta `compact_20260112` edit, which turns on threshold compaction, here at 100,000 input tokens. The last step appends the complete `response.content` rather than just the text, and that is how any summary, returned as a `compaction` block, gets included automatically.

```python
def chat(user_message: str) -> None:
    messages.append({"role": "user", "content": user_message})
    response = client.beta.messages.create(
        betas=["compact-2026-01-12"],
        model="claude-opus-5-6",
        max_tokens=16000,
        messages=messages,
        context_management={"edits": [{
            "type": "compact_20260112",
            "trigger": {"type": "input_tokens", "value": 100000},
        }]},
    )
    messages.append({"role": "assistant", "content": response.content})
```